The MCP Infrastructure Working Group maintains shared infrastructure for the Model Context Protocol project, and two of its initial deliverables are improvements. One is better provisioning of accounts, email and permissions. The other is better planning, voting and meeting services, which run at plan.modelcontextprotocol.io, voting.modelcontextprotocol.io and meet.modelcontextprotocol.io. The group's scope describes improving those three services together with their current owners.